**Comparison: Where Four Agent Architectures Work Best**

Anthropic's guide "Building Effective AI Agents" includes a pattern selection guide covering four architectures. Its advice on problem complexity and domain expertise fills out each entry.

**Single agents** work best for customer service processes for well-defined product categories, document processing with clear business rules, code review and basic development tasks, and routine analysis and reporting. They match single-domain problems such as answering product questions, processing returns and generating reports. For a single domain with established workflows, the guide recommends one agent with specialized Skills, meaning domain-specific expertise given to the agent, because Skills provide deep expertise without the complexity of multi-agent coordination.

**Sequential workflows**, which run steps in a defined order, work best for multi-step approval processes, content creation pipelines (draft → review → publish), data transformation and validation, and compliance checking with multiple criteria.

**Parallel workflows**, which run agents simultaneously, work best when multiple perspectives improve quality, when independent analyses can run at the same time, when speed matters more than coordination overhead, or when risk assessment requires diverse viewpoints. Both kinds of workflow suit multi-domain but predictable problems, for example employee onboarding, compliance workflows and standard analysis tasks.

**Multi-agent systems** work best for complex problem-solving requiring diverse expertise, research and analysis projects, dynamic customer interactions spanning multiple systems, and strategic planning and decision support. The guide assigns them complex, open-ended problems such as strategic analysis, research projects and system troubleshooting. When multiple distinct domains must coordinate, as when legal review works with financial analysis, it recommends a multi-agent system in which each agent has appropriate Skills.